Tomás once wrote a small git hook that borrowed the API key Claude Code was running with. It worked whenever Claude Code itself ran git behind the scenes. After an update, the hook began reporting that the key was missing, although Tomás was still signed in.

This is intended behavior. Claude Code 2.1.323 (November 12, 2026) changed its own ripgrep (the search program it runs) and most of its internal git commands to run without most of its sign-in tokens and API keys. A credential helper or hook that runs under such a git command no longer finds them.

The change covered most internal git commands and most of the credentials, not every one. For Tomás the practical result is that his hook can't count on inheriting Claude Code's tokens or keys, and he has to rewrite it so that it doesn't depend on them.